**Q: I'm new to all this and come from a management background. Is there an everyday comparison that makes "agent workflow" easier to picture?**

Anthropic's March 2026 article on common workflow patterns for AI agents compares a workflow to a manufacturing assembly line. Each station on the line has a skilled worker making decisions about their specific tasks, but the overall flow is designed ahead of time. That holds even when individual steps involve dynamic decisions like routing or retries. Agent workflows, Anthropic says, operate the same way: agents apply their intelligence within each step while a predictable process runs across the whole task. The article addresses managers directly: "If you've managed a team, you already understand workflows."